**Q: We keep our books in Finaloop. Is there any way to get at them from Claude, and is it something Finaloop actually made or a third-party thing?**

Yes, there is a plugin for that. It is called Finaloop and it is listed among the plugins in the Claude marketplace. The listing names Finaloop itself as the maker, so it comes from the company whose product holds your books. It also carries the "Anthropic verified" mark.

The listing describes its purpose in one line: "Work with your Finaloop books and business data from your AI assistant." That wording covers business data in Finaloop as well as the books. The marketplace page also includes a "View source" link for the plugin's source.